Typed properties double as a schema when PHP code asks Claude for JSON through structured outputs. The Claude PHP SDK looks at the PHP 8 types declared on a class, derives a JSON schema from them, and transforms that schema. You name the class in the request as `outputConfig: ['format' => Rsvp::class]`. For the class to qualify, it uses `StructuredOutputModelTrait` and implements `StructuredOutputModel`.

```php
use Anthropic\Lib\Concerns\StructuredOutputModelTrait;
use Anthropic\Lib\Contracts\StructuredOutputModel;

class Rsvp implements StructuredOutputModel
{
    use StructuredOutputModelTrait;

    public string $guest;
    public bool $attending;
}

$client = new Client();
$message = $client->messages->create(
    maxTokens: 1024,
    messages: [['role' => 'user', 'content' => 'Extract the RSVP: Maria will attend.']],
    model: 'claude-opus-5-6',
    outputConfig: ['format' => Rsvp::class],
);
```